**Q: How can I tell how far along the clinical-trial-protocol skill is during a run?**

There are two places to look. The clinical-trial-protocol skill in the anthropics/healthcare GitHub repository tells Claude to update `waypoints/intervention_metadata.json` after each step. That file is one of the skill's waypoints, the saved files that record its progress. The skill also tells Claude to show progress indicators to the user and to give clear feedback on what is happening. Its example indicators are:

```
Progress: 3/6 steps complete
Progress: 2/2 research steps complete
```

The count of six matches Full Protocol Mode, which runs Steps 0-5, and the count of two matches Research Only Mode, which runs Steps 0-1.